Good news for Saoirse, a mobile developer: her Claude Code bug didn't occur when she launched from an empty directory with `CLAUDE_CONFIG_DIR` set to the fresh `~/claude-clean/config` and the `--setting-sources user` flag, which turns off project configuration. Now she needs the guilty file.

That result places the cause in her user or project configuration. User files come first: she copies `~/.claude.json` and the files in `~/.claude` into `~/claude-clean/config` one at a time, checking whether each brings the bug back.

If none does, the project is next. In the same shell she changes to her project directory and starts Claude Code with the clean directory but without `--setting-sources user`. In Bash or Zsh:

```bash
CLAUDE_CONFIG_DIR=~/claude-clean/config claude
```

In PowerShell the variable is still set from the earlier launch, so plain `claude` is enough.